**Do I have to hand-edit JSON to change Claude Code's update channel? And why did the key vanish from my settings after I went back to latest?**

No editing is needed. Open `/config` and choose stable under **Auto-update channel**; Claude Code then writes `"stable"` to the `autoUpdatesChannel` key in your user settings, `~/.claude/settings.json`. Switching back to latest in `/config` deletes the key, which is why yours disappeared. That is harmless, since an unset key means Claude Code follows `"latest"`.

From the command line, `claude install stable` and `claude install latest` also save whichever channel you name. Homebrew installs ignore `autoUpdatesChannel`.